Four jobs are split across four sheets in the Excel file from Anthropic's tabular-review skill: showing the results, queuing cells for verification, recording how each column was defined, and reporting counts and reminders. Those jobs belong to `Review`, `Flags`, `_schema` and `_summary` respectively. This layout comes from the skill's Excel Output Spec in the corporate-legal plugin of the claude-for-legal repository.